"Where do I start, and what order do I learn this in?" asks a developer who handles ticketing for a community theater. He wants Claude to check seats and make reservations, but has never connected a model to his own functions.

Anthropic's tutorial "Build a tool-using agent" gives that order for the Claude API. It builds a calendar-management agent in five stages called rings, each a complete program that runs standalone and adds exactly one concept.

Ring 1 is a single hardcoded tool call: one tool, one user message, one result. Rings 2 through 4 write the agentic loop (call the API, run tools, return results, repeat) by hand, reaching a production-shaped agent with multiple tools, parallel calls and error handling. Ring 5 collapses all of that into the SDK tool runner, which in Python is `client.beta.messages.tool_runner()` in the beta namespace, at roughly half the lines.